**The value `all` in `access_mode` and `previous_access_mode`**

`access_mode` and `previous_access_mode` are the fields to consult when a change adds or removes an `owner/*` repository entry on a Claude Tag Bundle. In either field, `all` stands for `owner/*`. They matter because the `github_access_changes` item for such a change lists no repositories as gaining or losing write access. That item, one per affected GitHub organization, is part of the `ccr_agent_proxy_profile_updated` Activity Feed event. The Claude Tag API is in beta and open to Claude Enterprise organizations only.